**`user.custom_tool_result` and when it is sent**

`user.custom_tool_result` carries a custom tool's outcome back to a Claude Managed Agents (beta) session. In the Python async tools tutorial client, a background `deploy` function, started when `agent.custom_tool_use` arrives, sends it only after the tool has either succeeded or failed:

```python
try:
    text, is_error = run_deploy(tool_input), False  # Your own code
except Exception as error:
    text, is_error = f"Deploy failed: {error}", True
client.beta.sessions.events.send(
    session_id,
    events=[
        {
            "type": "user.custom_tool_result",
            "custom_tool_use_id": call_id,
            "content": [{"type": "text", "text": text}],
            "is_error": is_error,
        },
    ],
)
```

A failure gets a result too, because a call stays open until it has one.